A ticketing startup pays for Claude through its AWS bill. It wants several cooperating agents to reconcile venue payouts, a callback when session events occur in place of its polling script, and tool execution on its own machines.

All three arrived on Claude Platform on AWS on May 29, 2026, when Claude Managed Agents webhooks, multiagent orchestration, and self-hosted sandboxes became available there. Claude Platform on AWS is the Claude API on Anthropic-managed infrastructure accessible through AWS, with AWS billing and IAM authentication. Webhooks, whose event types include session and vault lifecycle events, replace the polling. Multiagent orchestration covers the cooperating agents. Self-hosted sandboxes are the alternative to running tool execution in Anthropic's infrastructure. The release brought new IAM actions and the `AnthropicSelfHostedEnvironmentAccess` managed policy, so the startup's AWS administrator should review IAM permissions when adopting these features.